**Placing a Claude product in the right category**

Knowing which of Anthropic's privacy explanations fits a given product starts with sorting that product into one of two groups. Someone using Claude Pro or Claude Free belongs with what Anthropic calls consumer products. Someone using the Claude API or Claude for Work belongs with what Anthropic calls commercial products. As an example of the split in practice, Anthropic's account of the Data Processing Addendum (DPA) addresses commercial products and leaves consumer products to be covered separately.